**Q: Someone told me the Code Modernization plugin reports something even if I enable it and never type one of its commands. Is that true?**

Yes, in one case. At the start of a Claude Code session, once per plugin version on each machine, the Code Modernization plugin sends numbers describing what it runs on: the operating system, python and path numbers that it also records when a command is typed. The purpose is to count once the machines where nobody gets as far as typing a command. This is the one number sent without you using the plugin. Like the rest of its counts, it goes through Claude Code's own telemetry, and nothing is sent while the plugin's telemetry is turned off.